**`handshake_response` in the Zoom plugin's RTMS bot example**

`handshake_response` is the message type that decides whether a signaling connection succeeded in the RTMS (Real-Time Media Streams) bot example of the Zoom plugin in anthropics/knowledge-work-plugins. The connection counts as established only when this message arrives with `status: 'success'`; an open socket alone is not enough. Any other status makes the bot close the socket and reject with `Handshake failed:` followed by `msg.error`.

```javascript
if (msg.status === 'success') {
    console.log('[SIGNALING] Handshake successful');
    resolve(ws);
} else {
    ws.close();
    reject(new Error(`Handshake failed: ${msg.error}`));
}
```